In the project plan for a bowling-league newsletter generator, a ticket reads "sign up for Claude billing on Azure" and blocks every other task. The developer assigned to it has been looking for a separate purchase page to complete first.

For Claude in Microsoft Foundry, usage is paid through the Azure Marketplace, and the subscription to that offer is part of the first Claude deployment. After choosing a model in the new Foundry portal's catalog and selecting **Deploy**, the developer handles three things:

1. Review the Azure Marketplace terms.
2. Select an industry.
3. Select **Agree and Proceed**.

That last selection accepts the terms and subscribes to the Azure Marketplace offer. The ticket can therefore be merged into the deployment task, which continues with the deployment name, model version and region scope.